# Three clusters, three versions of the same values file

The egress gateway of self-hosted Claude Managed Agents is a proxy, `cma-egress`, that carries sandbox traffic to the internet. On Kubernetes, its installation ends by turning on the sandboxes' side in `cma-values.yaml`. The entries for the cluster's API endpoint differ by cluster. Print the endpoint's addresses and port first:

```bash
kubectl get endpoints kubernetes -n default
```

**Cluster A: endpoint on port 443, no Amazon VPC CNI policy enforcement.** The base block is sufficient. Substitute your chosen gateway address, the two Service names from `kubectl -n cma-server get svc`, and your endpoint. Leave the file's remaining `egress` values in place.

```yaml
egress:
  mode: gateway
  gateway:
    serviceIP: 34.118.224.53   # the address that you chose
    serverService: cma-server
    serverEgressService: cma-server-egress
    apiServerCIDRs:
      - 203.0.113.10/32        # the cluster's API endpoint
```

**Cluster B: endpoint on another port, no Amazon VPC CNI policy enforcement.** Use the same block, and also set `egress.gateway.apiServerPort`, because the port isn't 443.

**Cluster C: Amazon VPC CNI enforces network policy.** Here `apiServerPort` remains `443`, and the rule for Cluster B doesn't apply. `apiServerCIDRs` gains one more entry next to the endpoint's addresses: the `CLUSTER-IP` of the `kubernetes` Service, written as a `/32`. Find it with `kubectl get service kubernetes -n default`.

All three clusters finish with the same command:

```bash
helm upgrade cma kubernetes/chart --namespace cma -f cma-values.yaml --wait
```

Should the upgrade halt on a conflict over `.spec.replicas`, run `kubectl -n cma scale deployment cma-dispatcher --replicas=1` and then the upgrade a second time.